**Q: We run Claude Desktop through our own LLM gateway. I figured Auto mode's risk checking all happens locally on the laptop. Is that right?**

Not by default. Auto mode has a safety check that reviews Claude's actions and blocks those it judges risky. In Claude Desktop on third-party (3P) with an LLM gateway, sessions by default ask the model provider behind the gateway to perform that review. Every request for a review describes the session to both your gateway and your provider, including details such as folder paths and a user name. Anthropic's guidance under "Turn off server-side Auto mode checks" and "Review of shell commands in Manual mode" explains which sessions ask and how to stop the requests.